"Attackers now automate most of the attack lifecycle, compressing what once took weeks into hours. Meanwhile, defenders still rely on fragmented tools and manual coordination." This contrast was offered to support the claim that AI has shifted the balance of power in cybersecurity. The speaker was Geng Sng, the CTO of Cogent, quoted in the claude.com case study on how that startup uses Claude to fix vulnerabilities.